Priya, a sales manager whose company has an Enterprise plan, uses Claude Cowork on her office desktop. At the airport she opens Claude on her phone and can't find it, although her brother, who pays for Pro, uses it on his.

Availability depends on both plan and platform. On desktop, Claude Cowork is available on all paid plans: Pro, Max, Ultra, Team, and Enterprise. On web and mobile, it is available on Pro, Max, Ultra, and Team plans, with Team in beta. Enterprise plans get Cowork on web and mobile only when an owner enables it.

Her brother's Pro plan therefore covers his phone, while Priya needs to ask an owner at her company to enable Cowork for web and mobile.